The `anthropic-user-profile-id` header carries a user profile's ID, the value that attributes a request to an end customer, on Claude Platform on AWS and on Claude Models on Google Cloud (Anthropic managed). Code that uses an SDK does not have to write the header by hand. The SDK has a user profile argument, and passing the ID in that argument sets the header on the request.